Salience skew is the weakness that `/claude-api build-eval` attaches to hand-written eval examples. The workflow asks the developer of a Claude-powered app for five to ten examples off the top of their head. Such examples usually lean toward what is salient to the author and away from what is frequent in actual use. They are therefore treated as a seed for the eval's input set and not as the whole of it.